# Running `/analyze-bond-rv` with and without a benchmark bond

The LSEG Financial Analytics Plugin, a partner-built plugin in the anthropics/financial-services GitHub repository, includes the `/analyze-bond-rv` command for bond relative value analysis. Its argument hint is `<ISIN, RIC, or CUSIP> [vs benchmark]`, and the benchmark part is optional. A benchmark is a second bond supplied for comparison.

| Aspect | No benchmark | Benchmark provided |
|---|---|---|
| Bond identifier(s) as ISIN, RIC or CUSIP | Required | Required |
| Valuation date | Optional, defaults to today | Optional, defaults to today |
| Pricing with `bond_price` | The bond(s) | The bond(s) and the benchmark |
| Side-by-side comparison in the report | Not called for | Included |

A benchmark changes the command's instructions in two places. During pricing, Claude is told to price the benchmark too, and when the report is synthesized, Claude is told to add a side-by-side comparison.

The core of the report is the same in both cases. It presents a bond summary table, a spread decomposition, a scenario P&L (profit and loss) table and a rich/cheap assessment. Three figures make up the decomposition: the G-spread (the bond's spread over the risk-free yield curve), the credit spread, and the residual between them.

Stress testing is a step of the workflow either way. The command calls `yieldbook_scenario` with five parallel rate shifts, stated in basis points (bp): -100bp, -50bp, 0bp, +50bp and +100bp. For every one of those scenarios, the price change and the P&L are extracted.